Expiry alone is enough to make a refresh fail in Sign in with Claude, which is in beta. The user may never have touched their claude.ai settings: they didn't unlink the app, and they didn't click **Log out of all devices**. If the refresh token that the app sends has expired, the request is still rejected, and the error matches the one those two actions cause, namely `invalid_grant`.